When a page of the local session list fails outright even though most of its sessions may be fine, a single session can be the cause. The Claude Compliance API, which lists Claude Enterprise sessions that ran on users' machines, fails the full request if one session's tags (labels like cost codes) are unreadable. The fix on the client side is a retry with backoff, and the status to catch is 503.